# Code review: a Claude for Outlook manifest for a DoD tenant

**Context.** This change edits the XML manifest that deploys the Claude for Outlook add-in to a Microsoft 365 DoD tenant. Such a tenant needs its own Microsoft Entra application, since Anthropic's multi-tenant application is available in the global cloud only. The submitted line:

```xml
<bt:Url id="Taskpane.Url" DefaultValue="https://pivot.claude.ai/?m=outlook-1.0.0.5&graph_client_id=YOUR_CLIENT_ID"/>
```

**Comment 1, blocking: bare ampersand.** An XML file cannot contain `&` by itself. Write the separator as `&amp;`.

**Comment 2, blocking: `graph_cloud` is missing.** This parameter tells the add-in which Microsoft cloud the tenant is in. DoD tenants share an authority host with GCC High, so `graph_cloud=us-gov-dod` is always required for DoD. Do not use `us-gov-high`, which belongs to GCC High. The other values are `china` for 21Vianet and `global`, the default, for Commercial and GCC.

**Comment 3, blocking: only one URL was changed.** Search the file for `https://pivot.claude.ai/?m=`. Every URL that begins this way needs the suffix, placed at the end and inside the quotation marks.

**Comment 4: unchanged lines are correct.** Lines that refer to a URL by `resid` need no edit, and the icon and support URLs stay as they are.

**Corrected line:**

```xml
<bt:Url id="Taskpane.Url" DefaultValue="https://pivot.claude.ai/?m=outlook-1.0.0.5&amp;graph_client_id=YOUR_CLIENT_ID&amp;graph_cloud=us-gov-dod"/>
```

Replace `YOUR_CLIENT_ID` with the client ID shown on the application's Overview page in the Entra admin center. The version after `?m=` can differ from `outlook-1.0.0.5` in your file. Once the edits are saved, upload and deploy the manifest.